Henrik writes a monthly newsletter for backend developers, and this issue compares database add-ons for coding assistants. One column in his table records what each product's page says about authentication and standards, and he wants to attribute each entry accurately.

For the Prisma plugin in the Claude plugin marketplace, a Prisma MCP (Model Context Protocol) integration for managing Postgres databases from Claude Code, the listing makes two statements. It says the integration supports "enterprise-grade security with OAuth", and it says the integration is compliant with GDPR, HIPAA, ISO 27001 and SOC 2. Henrik enters OAuth under authentication and those four names under compliance. Because both statements come from the marketplace listing itself, he labels them in his table as the listing's claims about the Prisma integration.